Data preparation and reconciliation are among the tasks for which the Alteryx plugin for Claude points to a particular skill. It covers Alteryx workflows, macros and analytic apps, including `.yxmd`, `.yxmc` and `.yxwz` artifacts, and can inspect, build, edit, run, repair and validate them. The marketplace listing on claude.com calls this skill alteryx-designer.